The written reply of the merchant agent in Anthropic's `commerce-agents` repository arrives at the end of a turn on the Messages API runtime. Components and chips come first, and the text is the final round, except with models before 5.5, whose separate loop closes a turn on the chips. A turn also has a limit on tool use: once a set number of rounds has passed, the closing round is run with no tools. The setting in `merchant_agent_runtime` that gives this number is `max_tool_iterations`.